**What is clinical-trial-forecast/prompts/trial_checklist_condense.md for?**

It is a prompt in the Clinical Trial Forecast skill, in the anthropics/life-sciences GitHub repository. The skill estimates the probability that a registered clinical trial meets its goal. This prompt tells Claude to take the item-level analysis of one trial, meaning the answers to individual checklist items, and condense it into that trial's analysis document and trial card.

The file is a template with five placeholders: `{{report_kind}}`, `{{indication}}`, `{{goal}}` for the report goal, `{{nct}}` for the trial's NCT id and `{{group_titles}}` for the worker group titles. It opens:

```
You are condensing the item-level analysis of ONE trial into the trial's analysis document and card, for a {{report_kind}} in "{{indication}}" (report goal: {{goal}}).
```